**Q: Our new entity has no high-volume wallets. I believe I can skip the rollup rules step in TRES onboarding. Am I right?**

Yes. In the TRES Finance plugin's tres-onboarding skill, the user can skip a step that isn't relevant, and rollup rules with no high-volume wallets is the very example the skill gives. Rollup rules set up transaction aggregation for high-volume wallets. Otherwise the skill has Claude work through the 8 steps in order. After each one, Claude is told to give a brief summary of what was accomplished and ask whether you're ready to move on.